Mei, a cloud consultant finishing a setup for a furniture retailer, has registered the client's key-service details with its Claude organization. Before she signs off, she wants to check the entry against the client's actual key service.

The Claude API's beta reference has an endpoint for that check. Validate External Key validates an external key config against the customer's KMS (key management service):

```
POST /v1/organizations/external_keys/{external_key_id}/validate
```

An external key config is the record created with `POST /v1/organizations/external_keys` and owned by the caller's organization. Mei takes that config's ID, places it where `{external_key_id}` appears, and adds `/validate` to the path. Validation has its own endpoint, separate from the create and update calls, and it uses `POST` rather than `GET`.